`openai-version`, `openai-processing-ms` and `authorization` are handled differently by the Claude API's OpenAI SDK compatibility layer, the feature that lets an official OpenAI SDK call Claude models. The layer returns neither `openai-version` nor `openai-processing-ms`. In contrast, `authorization` is fully supported. The credential for these calls is a Developer API key from the Claude Console, which replaces the OpenAI key.